A marketing lead at a furniture retailer has sat through many reviews that dissect last month's numbers and then end without anyone knowing what to do next. She wants her report to close by looking forward.

The `performance-report` skill, part of the marketing plugin in Anthropic's knowledge-work-plugins repository on GitHub, builds this into the structure it gives Claude. The eighth and last section of the report is "Next Period Focus". It follows the recommendations and contains three things: the top 3 priorities for the upcoming period, the tests or experiments to run, and the targets for key metrics.

She can request the report by running `/performance-report` with a time period or campaign. The plugin is designed primarily for Cowork, Anthropic's agentic desktop application, and it also works in Claude Code.